**The invite delete response in Anthropic's beta organization API has both `id` and `invite_id`. I assumed `id` identifies the deletion itself and `invite_id` points to the invite. Is that how it works?**

No, the two fields don't identify different things. In the `InviteDeleteResponse` object, both `id` and `invite_id` are strings holding the ID of the invite, and `id` always has the same value as `invite_id`. The difference is their status: `id` is deprecated. Its description reads, "Use `invite_id` instead; `id` always has the same value." If your code currently reads `id` from this object, switch it to `invite_id`. You will get the identical value.